Guests at a hotel chat with a C# concierge app in which Claude fetches their reservation through a tool. When the booking shows a family with small children, the hotel wants Claude's guidance to shift toward kid-friendly suggestions for the rest of the chat.

With the SDK's tool runner (beta), which loops over tool calls automatically, instructions can change partway through on models that support mid-conversation system messages and tool changes. There are two steps: take over the message history, then append a system message after that turn's tool results.

In C#, `PushMessages()` or `SetParams()` performs the takeover. The runner then skips its automatic append and doesn't run that turn's tool calls, so the app pushes the assistant message and tool result itself, and only when the stop reason is `tool_use`.

Rewriting the original system prompt is the route to avoid: message threads forbid it, and it invalidates preserved thinking blocks.